**What HTTP error code does Claude return when it declines to answer? I want to add it to our error mapping table.**

There isn't one to add. A refusal from the Claude API isn't reported as an error: the declined request comes back as a 200 response, so status-code mapping will never see it.

Batch processing follows the same logic. A refused request inside a batch gets the result type `succeeded`, which puts it among the results that look healthy.

The signal in both situations is `stop_reason`. For a single request, test whether the response's `stop_reason` is `refusal`. For a batch, make that check on every succeeded result. Give refusals their own branch in the success path of your code, separate from the error table.